Artifact content in conversations and the **Artifacts** tab is encrypted with the organization's key when Claude Enterprise uses customer-managed encryption keys (CMEK). The covered types are Claude Design, Claude Slides, Claude Docs, Claude Data, Claude Motion, Claude Sheets, Claude Whiteboards, and design systems, which are in beta. Data from the retired standalone Claude Design app might not be covered. CMEK also changes publishing: sharing is allowed within the organization, but not publicly.